A solutions engineer is preparing to put Claude Code in front of developers at a company whose AWS environment looks nothing like the textbook setup. She wants more than one reference deployment to compare before writing her own infrastructure.

The product she is deploying is Claude apps gateway, a private HTTPS endpoint that signs developers in through an OIDC identity provider and forwards their requests to a model upstream such as Amazon Bedrock. Anthropic's worked AWS example uses ECS Fargate or EKS, Amazon RDS for PostgreSQL and AWS Secrets Manager, and is a working example for customer-managed infrastructure rather than a supported production deployment. For further starting points, AWS maintains its own deployment samples for the gateway, covering a range of customer environments, at https://github.com/aws-samples/anthropic-on-aws/tree/main/claude-apps-gateway.